**Which key Terraform needs to manage Claude in Slack**

Setting up Terraform for Claude Tag starts with the prerequisites of the Claude Tag API, a beta limited to Claude Enterprise organizations, and with a credential. The credential is an Enterprise Admin API key. Give it the `read:claude_tag` scope in every case. If Terraform is going to apply changes to Slack channels or workspaces, add `write:claude_tag` too. Anthropic's provider finds the key in the environment, so set it in the variable `ANTHROPIC_API_KEY` where Terraform runs.